An added instruction can change behavior precisely as intended and leave a Claude app's cost unchanged. A 650-character directive did so in one measurement: the saving it generated was offset by the expense of sending it with every request. To judge such an edit fairly, price its tokens at the rate really paid once caching is accounted for, and subtract that amount from the saving. This accounting step is called charging an edit its own token mass.